Letting Claude Fable 5.1 read files from a working directory starts with telling it what the tool is called, what it does and which arguments it accepts. Those three pieces are the fields `name`, `description` and `input_schema`. For a tool named `read_file` that needs a file path as a string, the schema is:

```json
{"type": "object", "properties": {"path": {"type": "string"}}, "required": ["path"]}
```

The finished definition is a custom tool, and the Claude API receives it as an entry in the request's `tools` list.